**Q: The LP statements come out of our own generation system, so Anthropic's Statement Auditor managed-agent template treats them as trusted input, correct?**

No. The Statement Auditor template in anthropics/financial-services treats generated statements as untrusted, because the upstream system that produces them is out of scope for the template.

To handle that, it uses three-tier isolation, with each tier given its own tools and connectors. The first tier is `statement-reader`, the only one that touches untrusted documents. The second is `reconciler` / Orchestrator, which does not touch them and has a read-only `nav` connector. The third is `flagger`, the Write-holder, which does not touch them either and produces the sign-off file. Reading the untrusted statements and writing output therefore sit in separate tiers.